Datadog's metric query syntax, as given by the datadog-api skill in Anthropic's claude-tag-plugins repository, has this form:

```
space_agg:metric.name{tag:val, tag2:val2} by {group}.rollup(method, interval)
```

The leading `space_agg` is a space aggregator, one of `avg`, `sum`, `min`, `max` or `count`. Queries can also include arithmetic such as `a / b * 100` and functions such as `rate()`, `diff()` and `ewma_10()`, which behave as they do in the Datadog UI.